Mei writes a Claude Code plugin whose hook calls a bundled script, and the script needs the endpoint that users typed in at setup. Her hook is a single command string run by a shell, called a shell-form hook, and Claude Code rejects `${user_config.*}` references there.

She has two routes. The first is converting the hook to exec form, where values go in an `args` list and `${user_config.api_endpoint}` is substituted. The second keeps the shell form and uses the environment, because Claude Code exports each `userConfig` option to hook processes as `CLAUDE_PLUGIN_OPTION_<KEY>`, with the key uppercased.

Mei picks the second. The hook stays free of any option reference:

```json
{
  "type": "command",
  "command": "\"${CLAUDE_PLUGIN_ROOT}\"/scripts/process.sh"
}
```

Her `process.sh` then reads `$CLAUDE_PLUGIN_OPTION_API_ENDPOINT`.